Two colleagues building a scholarship application processor disagree over one line of instructions for Claude. One wants the bundled Python file executed. The other wants Claude to study its logic, because a new form layout needs an adapted approach. The current line names the file and leaves the action open.

In an Agent Skill (instructions in `SKILL.md`, optionally bundled with scripts), the wording should make clear which treatment is meant. Each colleague's intent has its own phrasing:

```markdown
Run `analyze_form.py` to extract fields
```

```markdown
See `analyze_form.py` for the field extraction algorithm
```

"Run" asks for execution, which is the most common case. "See" asks Claude to read the file as reference, which suits complex logic. For everyday applications the team picks the first line, since execution is more reliable and efficient for most utility scripts.